**Someone on our infra team asked whether Claude supports Workload Identity Federation. Every TypeScript snippet I've seen uses `ANTHROPIC_API_KEY`, so is the answer no?**

The answer is yes. Workload Identity Federation is among the authentication options for the Claude API, and the Anthropic TypeScript SDK documentation names it alongside API keys. Snippets tend to show a key because that is the client's default: `new Anthropic()` takes its `apiKey` from `process.env["ANTHROPIC_API_KEY"]` when you pass none. A default isn't the full list of choices, though. The Authentication page of the Claude Platform docs is where the available options, Workload Identity Federation included, are covered, so send your infra colleague there.